**Q: Quick check: the lead-triage score is out of 100, built from four parts of 25 each?**

Yes. The scoring model for HubSpot leads in the lead-triage skill of Anthropic's small-business plugin produces a composite score from 0 to 100. It has four dimensions, each scored 0–25, and they are summed to get the composite.

Engagement looks at recent replies, email opens and site visits. Company fit compares industry and size with the ideal customer profile. Urgency draws on keywords in notes and on lead age. The model also lists a recency penalty, which is subtracted from the composite and takes off as much as 25 points when the last activity was under 24 hours ago.